Threshold compaction, which has the API summarize older context at a token threshold, is listed as beta on seven platform entries: the Claude API, Claude Platform on AWS, Amazon Bedrock, Amazon Bedrock (bedrock-runtime), Claude Models on Google Cloud (Anthropic managed), Claude Models on Google Cloud (Google managed), and Microsoft Foundry. None of these offers it at a status other than beta.